**One collector for everyone who installs the Office agents manifest**

To give all users who install a custom add-in manifest the same OpenTelemetry collector, an administrator of a direct provider deployment of Office agents (Amazon Bedrock, Google Vertex AI, or a gateway, on Microsoft Office) edits the taskpane URL in that manifest:

```
https://<addin-host>/taskpane.html?otlp_endpoint=https://otel-collector.your-domain.com&otlp_headers=Authorization=Bearer%20<token>
```

Values must be URL-encoded, which is why the space after `Bearer` appears as `%20`. Passing `otlp_endpoint` and `otlp_headers` in the query string this way is the manifest URL parameter channel.